# Runbook: the wrong file is attached to a live Claude Managed Agents session

**Situation.** A Claude Managed Agents (beta) session is running, and someone notices that a stray file was mounted while the intended one was not. The session does not have to be recreated, because the session resources API can add, list and remove files after creation.

**Step 1: see what is mounted.** From a terminal, the `ant` CLI command is `ant beta:sessions:resources list`. The HTTP equivalent is `GET /v1/sessions/{session_id}/resources`. In Python, the entries arrive in `.data`, each with an `id` and a `type`:

```python
listed = client.beta.sessions.resources.list(session.id)
for entry in listed.data:
    print(entry.id, entry.type)
```

**Step 2: detach the stray file.** Deletion takes the session resource ID, a value shaped like `sesrsc_01ABC...` that the listing above prints and that an add call also returns. It is not the `file_` ID from the Files API upload. Use `ant beta:sessions:resources delete`, send `DELETE /v1/sessions/{session_id}/resources/{resource_id}`, or run this, where `stray_id` holds the resource ID:

```python
client.beta.sessions.resources.delete(stray_id, session_id=session.id)
```

**Step 3: attach the right file.** The add call expects a file that has already been uploaded, here held in `file`:

```python
resource = client.beta.sessions.resources.add(
    session.id,
    type="file",
    file_id=file.id,
)
print(resource.id)
```

Record the printed ID in case this file must also be removed later.

**A command that is easy to confuse.** `ant beta:files list` answers a different question. It lists files scoped to a session through the Files API, and it is not the command for managing mounted resources.